**No image to send: replying when capture breaks**

"Error: Failed to capture screenshot. Display may be locked or unavailable." is the kind of text to return when your application cannot grab the screen for Claude Platform's computer use tool (`computer_toolset_20260801`). The text takes the place of the PNG in a `tool_result` marked `"is_error": true`, tied to the original request by `tool_use_id` and tagged `"toolset_name": "computer"`. Deliver the block in the user turn. In this Python snippet, `block` is the `tool_use` block that asked for the screenshot:

```python
message = {
    "role": "user",
    "content": [
        {
            "type": "tool_result",
            "tool_use_id": block.id,
            "toolset_name": "computer",
            "content": "Error: Failed to capture screenshot. Display may be locked or unavailable.",
            "is_error": True,
        }
    ],
}
```